**Q: Code review question. A pull request changes `inference_geo` from `"us"` to `"global"` for Claude Sonnet 4.6 on Claude Platform on AWS and claims it saves money. True?**

Yes. On Claude Platform on AWS, `inference_geo: "us"` carries a 1.1x pricing multiplier for Claude 4.6 and later models, which includes Claude Sonnet 4.6. The value `"global"` is billed at standard pricing.

For Claude Sonnet 4.6, base input is $3 per million tokens at the standard rate, and the 1.1x multiplier makes it $3.30. Moving to `"global"` brings it back to $3.

Since `inference_geo: "global"` is the default, the author could also drop the parameter and get the same standard pricing.